"The Enterprise AI Transformation Guide for Retail" is an Anthropic guide on adopting AI in retail and e-commerce. It argues that getting past isolated pilots and building AI-native operations requires reimagining entire workflows around AI capabilities, rather than implementing point solutions. The guide also says that organizations that achieve breakthrough results in one function use those wins to catalyze adoption across the enterprise.